**Walkthrough: starting a Rust service that calls Claude on Google Cloud**

Suppose a developer is writing a ticket-classification service in Rust, and her company reaches Claude through Claude Models on Google Cloud (Anthropic managed). She needs a client library and some visibility into requests.

The library is the Claude Rust SDK, which launched in public beta on December 16, 2026. She installs it from crates.io:

```sh
cargo add anthropic
```

Her classifier wants predictable output, and the SDK supports structured outputs along with typed requests and responses. Streaming, retries, pagination, and OpenTelemetry tracing are also included. She notes one caveat in the project's README: before version 1.0, even a minor release of the SDK can include breaking changes.

Next she checks platform support. The SDK works with both forms of Claude Models on Google Cloud, Anthropic managed and Google managed. It also works with Amazon Bedrock, Claude Platform on AWS, and Microsoft Foundry. Its authentication options are an API key, Workload Identity Federation, and an `ant` CLI profile.

For visibility on the API's side, she turns to API tracing, in which the API itself exports spans (OpenTelemetry records of operations) for her requests. API tracing became available on Claude Models on Google Cloud (Anthropic managed) on December 15, 2026. Setting it up takes the `roles/claude.admin` role, which she doesn't hold, so she asks a colleague who does. The colleague can add an OpenTelemetry destination in the Claude Console or with the Admin API. After that, the API exports spans for the service's requests to the destination.